The `data/` directory is what you delete to clear the stored credentials of a Docker Compose install of a Claude Enterprise MCP tunnel. This happens in the last removal step, after the tunnel is archived. Give the full path, which protects other directories that have the same name:

```bash
sudo rm -r /path/to/mcp-tunnel/data
```

Replace the placeholder path with the install's own directory.